**One service has the refusal middleware, another replays the same history without it. Any catch?**

*Our chat backend stores Claude responses as is, including those `fallback` blocks. A nightly job resends the conversations with a plain client.*

There is one. A `fallback` block marks a handover from one model to another after a refusal. The client-side fallback middleware (beta) removes these blocks from the history before it sends a request, which is why your backend can store responses unchanged.

The plain client does no such cleanup. It sends `fallback` blocks as they are, and the API then needs a `server-side-fallback` beta on that request. Either add that beta to the nightly job or register the middleware on its client. The middleware handles only Create a Message calls made through the beta namespace.